**Why users of a JSON generator app end up selecting text manually**

Picture an AWS EventBridge rule generator built on the Claude API. A user enters a description such as "Rule to monitor EC2 instances", clicks generate, and expects JSON that is ready to copy. Copying everything fails if the reply opens with "```json", closes the code block, and adds an explanatory sentence, even though the JSON itself is correct. The Claude Academy course "Building with the Claude API" uses this app to illustrate Claude's default response format: markdown wrapping plus commentary.